An MCP client can state its protocol version, identity and capabilities inside the request that asks a server for its resources. In the Model Context Protocol 2026-07-28 example, these values sit in the `_meta` object within `params`, under the keys `io.modelcontextprotocol/protocolVersion`, `io.modelcontextprotocol/clientInfo` and `io.modelcontextprotocol/clientCapabilities`. The method carrying them is `resources/list`.

```json
{"jsonrpc": "2.0", "id": "list-resources-example", "method": "resources/list", "params": {"_meta": {"io.modelcontextprotocol/protocolVersion": "2026-07-28", "io.modelcontextprotocol/clientInfo": {"name": "ExampleClient", "version": "1.0.0"}, "io.modelcontextprotocol/clientCapabilities": {}}}}
```